**Q: I'm new to this. When Anthropic's Small Business plugin pulls my leads, where does it look in each CRM?**

Each CRM models leads differently, and the plugin's CRM field mapping in `crm-of-record.md` defines the lead pool for each:

- **HubSpot:** Contacts filtered by `lifecyclestage` = `Lead`/`MQL`.
- **Salesforce:** the `Lead` object with `IsConverted = false`. The filter is needed because a converted lead's row persists and must be excluded.
- **Zoho CRM:** the `Leads` module, which is a separate module rather than a stage on a contact.

Monday.com is the exception, since it has no lead object. Its shape, where a board serves as the CRM, is covered in the plugin's crm-autopilot skill.